**Q: curl one-liner to test a zipped plugin marketplace against claude.ai?**

Call the Claude API endpoint Validate Plugin Marketplace Archive:

```bash
curl https://api.anthropic.com/v1/organizations/plugin_marketplaces/validate_archive \
    -H 'Content-Type: multipart/form-data' \
    -H 'anthropic-version: 2026-10-21' \
    -H "Authorization: Bearer $ANTHROPIC_API_KEY" \
    -F 'archive=@/path/to/archive'
```

Replace the path with your `.zip` of the marketplace directory (at most 32 MB). The key must be an Admin API key with the `read:plugins` or `write:plugins` scope. You get back a report on whether the marketplace would synchronize into claude.ai, and the marketplace is neither connected nor stored. The limit is 10 requests per minute per organization, shared with the repository validation endpoint. It works for Claude Enterprise organizations only, not for Claude Platform (Claude Console) organizations or those with HIPAA readiness enabled.